**Q: New to Claude Code hooks. Mine prints JSON that validates fine, there's no error anywhere in the transcript, and yet its decision is ignored. Where do I even start?**

Two causes produce that silent failure, so check both. The first is extra output ahead of the JSON: something else writes to stdout before your hook does, most often an unconditional `echo` in your shell profile, and the output then no longer begins with `{`. The second is a field at the wrong level of the JSON. For example, `permissionDecision` has to sit inside `hookSpecificOutput` and not at the top level. Starting Claude Code with `claude --debug` and reading the debug log helps you tell which cause applies.